# Preparing Windows Devices for Claude Desktop in Claude for Government

Before an organization pushes Claude Desktop to a Windows fleet connected to Claude for Government, its IT administrators and desktop engineering teams confirm that the devices and policies are ready. The Windows fleet checklist exists for that purpose. Several of its items concern a virtual machine that Claude Desktop runs on each device. Two features depend on that virtual machine: Cowork, which is the agentic workspace in Claude Desktop, and Advanced file analysis in Chat.

## Operating system

A device in Windows S mode cannot run Claude Desktop. Windows 10 and Windows Server 2022 carry a version condition: deploy Claude Desktop 6.28899.6 or later on them, since earlier versions can leave Cowork unable to start on those two systems.

## Hardware capacity

Plan for a minimum of 8 GB of memory per device. Below that amount, Cowork tasks can run slowly or fail. For storage, the relevant drive is the one that holds `%LOCALAPPDATA%`, because Cowork keeps its workspace there. That drive should have about 20 GB free.

## Package format

The choice of installer determines which features users receive. Cowork and Advanced file analysis in Chat are available only when Claude Desktop was installed from the `.msix` package. A fleet that still has legacy `.exe` installs should replace them with a current version of the `.msix`.

The `.msix` package is self-contained. No separate runtime or framework has to be installed on the device first.